Moving clouds looks like a way to save money for a car-wash booking assistant. It runs Claude Sonnet 5 on the first-party Claude API with US-only processing, and the developer wonders whether another storefront drops the extra 10 percent.

The same multiplier shows up on four platforms. On the Claude API, Claude Platform on AWS and Claude Models on Google Cloud (Anthropic managed), `inference_geo: "us"` keeps inference in the US and costs 1.1x the standard rate on Claude 4.6 and later models. Claude in Microsoft Foundry doesn't use that parameter. There, Azure-hosted deployments with the US Data Zone Standard deployment type keep inference in the United States and carry the same 1.1x.

Switching among these four leaves the multiplier in place. The partner-operated platforms, Amazon Bedrock and Claude Models on Google Cloud (Google managed), have their own regional pricing.